A hair salon's booking agent uses a calendar vendor's MCP server with tools to list slots, move appointments and permanently delete them. The developer has reviewed those three but cannot predict what the vendor ships next month.

Claude Managed Agents (beta) lets the MCP toolset carry two layers of permission policy. In the toolset's `configs`, set a policy for each tool by hand. Listing slots only reads data, so it gets `auto`, which lets the server evaluate each call. Moving an appointment changes data and also gets `auto`. Permanent deletion is a change outside the sandbox that cannot be undone, so it gets `always_ask`, which holds the call for approval.

In the toolset's `default_config`, set `always_ask`. Any tool without its own policy, including one the MCP server adds later, then waits for approval.